Drop the item, or change its state and try again? A Compliance API client processing a queue chooses by status. Dropping is right when the message names a resource that was deleted or never existed, the usual meaning of 404 Not Found, though that status has exceptions. Changing state first, such as by detaching child resources, is right when the request conflicts with the resource as it currently stands. That case is 409 Conflict.